**Q: Document blocks need `ContentBlockParam.ofDocument()` in the Claude Java SDK. Is there a similar conversion step before I pass an adaptive thinking config?**

There isn't. The `MessageCreateParams` builder has a `.thinking(ThinkingConfigAdaptive)` overload, so the built object goes in as it is, with no union type (a wrapper that holds one of several variants) to construct by hand. The class lives in `com.anthropic.models.messages`:

```java
import com.anthropic.models.messages.MessageCreateParams;
import com.anthropic.models.messages.ThinkingConfigAdaptive;

ThinkingConfigAdaptive adaptive = ThinkingConfigAdaptive.builder().build();

MessageCreateParams params = MessageCreateParams.builder()
    .model("claude-opus-5-6")
    .maxTokens(16000L)
    .thinking(adaptive)
    .addUserMessage("Which sorting algorithm suits nearly sorted data?")
    .build();
```

Adaptive thinking lets Claude decide when and how much to think, and it is the recommended mode for Claude 4.6+ models. On Claude Opus 5.6, the model in this example, thinking is always on, so the call is equivalent to omitting it.